**Choosing the right identifiers for searching tools**

Elena's internal operations agent has a large catalogue of tools, and she wants to give the model a way to search it. Two snippets from colleagues use different strings, and she cannot tell whether one is a typo.

Both may be valid, because the Claude beta Messages API has two tool search tool variants, BM25 and regex. Each has one fixed `name` and accepts two `type` values, one dated and one undated.

The BM25 variant has `name: "tool_search_tool_bm25"`, with `type` `"tool_search_tool_bm25_20251119"` or `"tool_search_tool_bm25"`. The regex variant has `name: "tool_search_tool_regex"`, with `type` `"tool_search_tool_regex_20251119"` or `"tool_search_tool_regex"`.

```json
{"type": "tool_search_tool_bm25_20251119", "name": "tool_search_tool_bm25"}
```

```json
{"type": "tool_search_tool_regex", "name": "tool_search_tool_regex"}
```

Elena checks that the date suffix appears only in `type` and that both strings in a declaration refer to the same variant.